**A forwarded link and a mismatched login**

A bakery's part-time developer is adding Claude to a cake-order assistant. During setup he typed the shop's shared mailbox as the contact, then opened the resulting email in a browser where he was logged in under his own name. The page now reads "Signed in as a different account".

This happens while activating the Anthropic organization for Claude Models on Google Cloud (Anthropic managed). After **Activate** is clicked on the Claude page in the Google Cloud console, the Anthropic setup flow asks for a contact email address and sends a setup link there.

The fix takes two moves. He clicks **Log out and continue**, then uses the address that he entered as the contact, the shop's mailbox in this case. From there the flow continues to the organization's name, entity type, country and intended use.